A crossword publisher generates draft clues with one job on Claude Opus 4.8 and checks them with another on Claude Opus 5. Its organization is on an older arrangement with Anthropic under which no data is retained, and the developer is about to swap both model IDs to `claude-fable-5-2`.

One account task has to come first. That arrangement is legacy zero data retention (Legacy ZDR), and both Opus models are available under it. Claude Fable 5.2 requires 30-day data retention and isn't available under Legacy ZDR unless Anthropic expressly authorizes it. On the Claude API, a request from an organization or workspace without 30-day retention returns a 400 `invalid_request_error`.

Before changing anything else, the publisher either enables 30-day retention for the workspace or confirms eligibility with its Anthropic account team. The code changes follow after that.